Nowhere in the code of a climbing gym's route-description bot does a date or an edition number appear. Its author concludes that the bot's calls to Claude aren't tied to any edition of the interface, and he writes that in a design note. A typical call through the Anthropic Rust SDK (beta) looks like this:

```rust
let params = MessageCreateParams::builder()
    .model(Model::ClaudeOpus5_6)
    .max_tokens(1024)
    .messages([MessageParam::user("Hello, Claude")])
    .build();
let message = client.messages().create(params).await?;
```

The note needs correcting. Every request to the Claude API uses an API version, and requests made through the `anthropic` crate are no exception. The snippet names no version because the SDK sends one itself. For the currently documented version of the Rust SDK, that API version is `2026-10-21`. The author rewrites the note to say that the bot's requests are versioned and that the SDK supplies the value.